**"Run setup again": a token check and a warning**

"Run setup again" is the Claude Enterprise MCP tunnel repair for repeating setup, and it fits only when setup either needs no token or has a valid one. If a token is required, for instance to add its certificate authority (CA) to the tunnel, and none is valid, switch to "Run setup with a new token." Leave the `mcp-tunnel` Secret in place on Helm and Argo CD, and `data/` on Docker Compose. Either can contain a CA the tunnel already has, and setup keeps that CA.